About a third off, with no measurable drop in quality, is what delegation earned in Anthropic's tests when a job exceeded one context window. The comparison was against the lead model working alone at its default effort, and the subagents ran on the next Claude model down, as many as 25 at once. Routine work carries no such figure and calls for a measurement first. On the Claude Platform this arrangement is the orchestrator strategy.